**Short prompts work, long generations die with no response at all**

*From our office network, my Go app's brief Claude API calls are fine. When I raise `MaxTokens` for a long report, the call sits there and eventually fails with nothing back from Anthropic. I'm not streaming. What could be going on?*

A dropped idle connection is one possible cause. Some networks close connections that have been idle for a certain period, and that can make a request fail or time out before any response from Anthropic reaches you. For this reason, avoid setting a large `MaxTokens` value on a non-streaming request. For longer-running work with the Anthropic Go SDK, consider the streaming Messages API, which you call with `client.Messages.NewStreaming()` in place of `client.Messages.New()`.